The first-apply rule in Claude Tag's Terraform provider also governs channel replacement. When you change `slack` and the new Slack channel is already set up in Claude Tag, the apply clears whichever of `enabled`, `instructions`, `model`, `environment_id`, and `guest_policy` your `settings` leave out. The channel then inherits those settings, and the values it had stored can't be recovered. The Claude Tag API is in beta and available only to Claude Enterprise organizations.